**Doing a pre-migration review for Claude Opus 5.6. Our config sets `top_p` and `top_k` but no temperature, and one endpoint ends its message list with a partial assistant reply. Any problems?**

Both are problems. Messages API requests to Claude Opus 5.6 have to omit all three sampling parameters, `temperature`, `top_p` and `top_k`, so leaving out temperature alone doesn't satisfy the rule. The partial assistant reply is a prefill, meaning an assistant turn placed at the end of `messages` (`Messages` in C# and Go), and Claude Opus 5.6 doesn't allow that either. Breaking either rule can return a 400 error, whichever model you're coming from. Delete the two parameters from the config, and remove the trailing assistant turn from that endpoint.